Lucía, a data analyst who codes on the side, has written a TypeScript server and an HTML page for a small chart viewer meant for an AI chat. Her files use `import` statements, and she keeps retyping long commands from her shell history to build the page and start the server.

For a manually set up MCP App (an interactive UI served over the Model Context Protocol), `package.json` handles both matters:

```json
{
  "type": "module",
  "scripts": {
    "build": "vite build",
    "serve": "npx tsx server.ts"
  }
}
```

Setting `"type": "module"` turns on ES module syntax. The `build` script calls `vite build`. The `serve` script starts `server.ts` through `tsx`, which executes TypeScript. From the app folder, Lucía now runs `npm run build` and then `npm run serve`. The project needs Node.js 20 or higher, with `vite` and `tsx` installed as development dependencies.